**An endpoint's life cycle, request by request**

Over its lifetime, a URL that receives Anthropic's organization events is registered, inspected, edited, given new secrets, and finally removed. In organization webhooks, a Claude API beta, the Admin API covers each stage. Register with `POST /v1/organizations/webhooks` and see every endpoint with `GET` on that path. For a single endpoint, `/v1/organizations/webhooks/{webhook_endpoint_id}` accepts `GET` to read, `POST` to update, and `DELETE` to remove. Appending `/regenerate_signing_secret` to that path and sending `POST` issues a new signing secret. Unless you use the SDK or the CLI, which add it for you, set `anthropic-beta: webhooks-2026-10-07` on all six.